The number of user profiles you need on Claude Platform can hinge on work done beforehand. User profiles are the records that attribute Claude API requests to end customers, the people or companies using Claude through your product. Two situations trigger the earlier work: giving end customers zero data retention on certain models, or offering them Enterprise Frontier Safeguards. In either one, begin by classifying each offering, because that classification determines the count.